**Q: Looking at a Claude Office add-in manifest we just built, the gateway token sits after a `#` in the URL while the region is a normal query parameter. That's intentional, right?**

Yes. `build-manifest.mjs`, the script in Anthropic's claude-for-msft-365-install plugin, splits the configuration it adds to the taskpane URL into two groups. Six sensitive settings are placed after the `#`: `gateway_token`, `azure_api_key`, `google_client_secret`, `otlp_headers`, `inference_headers` and `mcp_servers`. Every other setting, a region included, is written as a query parameter. If you have manifests that were built with earlier versions, regenerate them and redeploy.